"File not found," says the terminal, after the developer of a plant-nursery ordering bot looks for `shared/evals/report/build-report.mjs` inside his own repository. He wants the results page for the eval round that just ended.

He is looking in the wrong place. In a `/claude-api hillclimb` run, the claude-api skill's loop for improving an app against a fixed eval, the report builders' paths are relative to the skill's base directory. There are two of them, and what is on disk decides the choice:

- `shared/evals/report/build-report.mjs`, the full viewer, is used whenever it is present.
- `shared/evals/report/build-report-lite.mjs` is used otherwise.

If the skill's directory holds only the lite file, that is the correct builder for him. He runs whichever applies with `node` or `bun` on `.claude/hillclimb/<flow>/`, once the round's runner has exited.